After you return client tool results in a turn where Claude also called web fetch directly, do not assume the continuation opens with prose. Claude's new text comes later, and the Claude API response gets a new stop reason such as `end_turn`. The first item holds the fetched page: a `web_fetch_result` giving the `url` and a `document`, which can have a source like this:

```json
{
  "type": "text",
  "media_type": "text/plain",
  "data": "Full text content of the article..."
}
```

That leading block is of type `web_fetch_tool_result`.